**`cache_control` inside a turn-scoped block fails validation**

`cache_control` is rejected on any block of a turn-scoped system message, meaning a `role: "system"` message with `clear_at: "next_user_message"` (Claude Messages API beta, header `mid-conversation-system-clear-at-2026-08-21`). The error names the message and block index:

```text
messages.3.content.0: cache_control is not permitted on a turn-scoped system message (clear_at: 'next_user_message')
```

Such a message is cleared once a later user message exists, and a cleared message is never included in a cache key. A breakpoint there would have nothing to match. The top-level automatic caching field skips these messages when it selects a breakpoint.